**How do I read an existing RBAC group from Terraform with Anthropic's provider, and what do I have to pass in?**

Use the `anthropic_beta_rbac_group` data source, which is part of the Anthropic Terraform provider. An RBAC Group is a role-based access control group, and this data source reads one of them. It has a single required argument, `rbac_group_id`, a String holding the ID of the RBAC Group you want. Nothing else is required, so once you have the ID you can perform the lookup. Keep in mind that the Anthropic Terraform provider is public beta, pre-release software, and Anthropic warns that there may be breaking changes during development that require updates to your configuration.